Now and then, a telescope retailer's router gives a long, rambling email a surprising label. The developer is adding a debug panel that shows how Claude arrived there.

The Claude API provides this through a request setting, `thinking: {"type": "adaptive", "display": "summarized"}`. The response then carries a summary of how Claude reached the classification in its `thinking` blocks, which are content blocks separate from the text answer. With the Python SDK:

```python
import anthropic

client = anthropic.Anthropic()

message = client.messages.create(
    model="claude-haiku-5-5",
    max_tokens=2048,
    thinking={"type": "adaptive", "display": "summarized"},
    messages=[{"role": "user", "content": classification_prompt}],
)
thinking_blocks = [b for b in message.content if b.type == "thinking"]
```

`classification_prompt` holds the ticket and the labeling instructions. The panel must cope with an empty list: with this adaptive setting, Claude can skip thinking when a ticket is simple, and such a response includes no `thinking` block.